**My sync tool loops over Claude Tag Bundle IDs and a few always fail. Which Bundles should it skip, and how do I recognize them?**

Three kinds resist changes through the Claude Tag API (beta, Claude Enterprise organizations only), and the response tells them apart:

| Bundle | Response |
| --- | --- |
| The on-call Bundle, attached by claude.ai in an on-call setup | `400` `bundle_on_call` when you change its contents |
| A Bundle with an unsupported attachment, such as to a project | `400` `bundle_attachment_not_supported` for any contents change except deleting credentials |
| A Bundle that Claude Tag manages for itself | `404` for requests |

Contents here means instructions, repositories, plugins, credentials, and domain entries. Send those changes to someone who can edit the Bundle in claude.ai.